Fourteen dollars back for each dollar spent on AI developer tooling, plus one full work day per sprint reclaimed from tedious review work, were the returns that engineering teams reported after adopting a set of Claude-powered developer tools. The tools are Bito's, and the figures appear in Anthropic's case study on the company.